**Steering tone on Claude Haiku 5.5 without sampling knobs**

*I turn `temperature` up for marketing copy and down for legal-sounding summaries. How do I get the same control after migrating from Claude Haiku 4.5?*

Move that control into your prompts. On Claude Haiku 5.5, leave `temperature`, `top_p` and `top_k` out of Messages API requests and guide the model's behavior through prompting instead. In practice, delete all three sampling parameters from your request code, including any defaults that a wrapper adds, and write down what each setting was standing in for. The marketing prompt might ask for varied, playful wording, while the summary prompt might ask for restrained, literal phrasing.